**Architecture, libc and permission mismatches in containers**

A container can hold a Claude Code executable meant for a different architecture or libc, or one whose execute permission was dropped while the image was being built. In each case the file is present but the Claude Agent SDK, Python or TypeScript, can't launch it. Installing the SDK again inside the image build gets a platform-matched file, and rebuilding the image for its runtime architecture is the alternative. These are the usual causes and remedies when the failing file is the SDK's bundled Claude Code binary.